# Self-test: true or false about prompting Claude Opus 4.8

**1. Claude Opus 4.8 needs the long frontend-design skill snippet to avoid generic-looking interfaces.**
False. Anthropic recommended that lengthier snippet with earlier models. Claude Opus 4.8 requires less frontend design prompting than previous models to stay clear of the generic patterns that users call the "AI slop" aesthetic, and it produces distinctive, creative front ends with more minimal guidance.

**2. The short `<frontend_aesthetics>` snippet for Claude Opus 4.8 contains only prohibitions.**
False. This block of prompt text does forbid several things: overused font families (Inter, Roboto, Arial, system fonts), cliched color schemes (particularly purple gradients on white or dark backgrounds), predictable layouts and component patterns, and cookie-cutter design that lacks context-specific character. It then ends with a positive instruction:

```text
Use unique fonts, cohesive colors and themes, and animations for effects and micro-interactions.
```

**3. That snippet can be combined with other design prompting.**
True. On Claude Opus 4.8 it works well alongside the two approaches for variety: specifying a concrete alternative design, and having the model propose options before building.

**4. Literal instruction following makes Claude Opus 4.8 a weaker choice for extraction pipelines.**
False. Literal instruction following means the model acts on what the prompt says without inferring further requests. The upside is precision and less thrash. Claude Opus 4.8 generally performs better for structured extraction, for pipelines where predictable behavior is wanted, and for API use cases with carefully tuned prompts.

**5. The literal reading is equally strong at every effort level.**
False. Claude Opus 4.8 interprets prompts literally and explicitly, and particularly so at lower levels of the effort parameter, the setting that trades capability for speed and cost.